**Our nightly sync only refetches plugins whose `updated_at` moved. That catches every change, right?**

It misses some. In the Claude Enterprise Plugins API, `updated_at` moves when the served version (the one members get) changes, when the plugin becomes pinned, and normally when a new version is stored. A waiting version, one stored but not yet served, moves it on becoming served and not necessarily at storage time.

The timestamp stays put when installation settings change, when shares change, and when only `content_scan` changes, such as a scan verdict arriving later. For a security inventory, page through `GET /v1/organizations/plugins?limit=100` on every run and read `content_scan` for each plugin. Comparing `latest_version_id` with your previous run's value reveals waiting versions.